**I'm fairly new to OAuth and building my first Claude connector. Sign-in works, but I'd like Claude to get a refresh token as well. Is there a setting in Claude that I flip?**

The trigger is on your side, in your authorization server's metadata. When that metadata lists `offline_access` in `scopes_supported`, Claude appends the `offline_access` scope to its OAuth request in order to obtain a refresh token.

Check that you're editing the right document, because two of them have a `scopes_supported` field. The protected resource metadata, which describes your remote MCP server, supplies the scopes Claude requests when your `401` header has no `scope` parameter. The authorization server metadata, served at that server's `/.well-known/` paths, is the one Claude checks for `offline_access`.